Two benchmarks and one alternative are set against the user's own project in a table comparing type, X-score and Y-score, the scores being ratings on the project's two evaluation axes. After the table come three action items, which call for strengthening the score or argument on the X-axis, doing the same on the Y-axis, and aligning communication with key stakeholders. This is how the Impact Assessment Document ends, as laid out by the Optimization Function Selection skill in Anthropic's bio-research plugin.